Lin, a QA tester who prefers Command Prompt to PowerShell, can see `claude.exe` in her user folder on Windows, but CMD refuses to run `claude` by name. She suspects Windows doesn't know where to look.

Windows CMD searches the directories listed in PATH, so she filters that list for the Claude Code install folder:

```batch
echo %PATH% | findstr /i "local\bin"
```

When nothing prints, the folder is absent. The fix is done in the Windows interface: she opens System Settings, goes to Environment Variables, and adds `%USERPROFILE%\.local\bin` to her User PATH variable. After restarting the terminal, she verifies the result:

```batch
claude --version
```

Should `claude` still be missing in a terminal that runs inside an editor, she quits and reopens the editor too, because that terminal takes its PATH from the editor.